Plugin reads that depend on the Compliance API being on are the mark of a key whose only read scope is `read:compliance_org_data`, which covers organization metadata (names, types, roles, groups) and effective settings. With the Compliance API on, a Compliance Access Key holding it reads a Claude Enterprise organization's plugins unaided. With it off, the Plugins API answers that key's `GET` requests with `400`, or with `404` if the key has no organization of its own. The `400` does not apply to keys that additionally carry `read:plugins` or `read:org_audit`.